**Which DeBank endpoints does the TRES balance validation skill hit?**

Two for each EVM wallet, both fetched via bash. The `tres-asset-balance-validation` skill, part of the TRES Finance plugin for Claude Code, gets token balances from `https://pro-openapi.debank.com/v1/user/all_token_list`. That endpoint covers all chains without requiring a `chain_id`. DeFi protocol positions come from `https://pro-openapi.debank.com/v1/user/all_complex_protocol_list`, which returns LP, staking and lending positions together with their underlying token amounts. The skill compares the first set against regular TRES balances and the second against the DeFi positions that TRES reports. Only EVM-compatible wallets are fetched, which the skill describes as a DeBank limitation.